Swapping a different driver into Claude's computer toolset follows four steps: construct the driver, put it in `tools`, loop over the SDK's tool runner, and close the driver once the loop finishes. The pattern carries over because the Computer Toolset Quickstart's entry script depends on nothing beyond the Anthropic SDK's abstract toolset. That script applies the steps to the example VNC driver and prints the model's messages on arrival, with tool calls ahead of the final answer. It is named `run.py` in Python and `run.ts` in TypeScript, and the README marks it "Start here."